**Compiling a compatibility sheet. What's the widest list of Claude models that can answer with thinking turned off, and on which platforms does it hold?**

The full list has ten models, all through the Messages API. Three are limited to `high` effort or lower: Claude Opus 5 and Claude Haiku 5.5 (with `disabled`) and Claude Sonnet 5.5 (with `between_tools`). The other seven are Claude Opus 4.8, Opus 4.7, Opus 4.6, Opus 4.5, Sonnet 5, Sonnet 4.6 and Haiku 4.5.

All ten apply on the Claude API, Amazon Bedrock (bedrock-runtime), Claude Platform on AWS, Claude Models on Google Cloud (both Anthropic managed and Google managed) and Microsoft Foundry (hosted on Anthropic). Give Amazon Bedrock and Microsoft Foundry (hosted on Azure) separate rows, because their lists are shorter.